**I'm new to Zoom development and my web meeting feature is acting up. What does the Zoom plugin's Meeting SDK Web runbook tell me to look at first?**

Its first check is the integration surface, meaning which Zoom mechanism your app actually uses. The Meeting SDK Web preflight runbook in the partner-built Zoom plugin for Claude asks you to confirm that you are on a Meeting SDK embed path for Web, and not relying only on a REST `join_url`. The same step adds a warning about wrapper platforms, which it lists as Web, React Native and Electron: these require extra runtime and bridge checks.